`putAdditionalHeader`, `putAdditionalQueryParam` and `putAdditionalBodyProperty` are the Anthropic Java SDK methods for setting undocumented request parameters. As their names indicate, they cover an extra header, an extra query parameter and an extra property in the request body. They exist because the SDK's types are designed around the documented Claude API, while the SDK also supports parts of the API that are undocumented or not yet supported.